The Shopify plugin for Claude serves existing merchants as well as people starting out. Its Claude marketplace listing says that a user who already has a Shopify store can connect it and then manage inventory across locations, create discount codes, review orders and customer details, and pull analytics on the store's performance.